A property management company runs two Claude assistants. The rent proration helper rushes through multistep cases, and the tenant FAQ bot deliberates over simple questions. The developer has already chosen an effort level for each, effort being the main control over how often and how deeply Claude thinks, yet both habits remain.

When Claude's adaptive thinking still runs too short or too long at the chosen level, a line in the system prompt steers it on every turn. For the proration helper, this line asks for more:

```text
This task involves multistep reasoning. Think carefully before responding.
```

For the FAQ bot, this one asks for less:

```text
Thinking adds latency and should only be used when it will meaningfully improve answer quality, typically for problems that require multistep reasoning. When in doubt, respond directly.
```

On Claude Sonnet 5.6, asking for direct answers can cause mistakes in multistep calculations.